The "class balance" check in the eval-audit-and-sweep audit checklist, from Anthropic's "Picking the Right Model" workshop, applies to classification-style evals. It has Claude examine the distribution of expected labels, because a heavily skewed set lets a constant-prediction baseline look deceptively strong. The checklist's recommendation is to report the majority-class baseline, meaning the score earned by always predicting the most common label, alongside the model scores.